Debugging a weather-dashboard agent, a developer has it print the environment variable that should hold her forecast provider's key. The output looks nothing like the key, yet requests to the provider succeed.

This is how `environment_variable` credentials behave in Claude Managed Agents. Such a credential sits in a vault, the platform's credential store, and is keyed by `secret_name`, which is the name of the environment variable. Inside the sandbox, where the agent's commands run, the variable contains only an opaque placeholder. The real secret is substituted into the outbound request at egress, as the request leaves the sandbox, and only for the credential's allowed hosts. What she printed was the placeholder. To set one up, `secret_name` must be the variable name that the client reads. The type is not yet supported on self-hosted sandboxes.